**Q: I'm a small legal team and often there's nobody above me on a deal. Am I right that the commercial-legal plugin's setup lets me say I make the call myself?**

Yes. In the cold-start interview of the commercial-legal plugin in Anthropic's claude-for-legal repository, "I decide myself" is one of the accepted answers to the approval-levels question. The others are a name or a role, such as the GC, your boss or the deal partner.

The question asks who signs off when a review finds something needing a more senior decision: a term above playbook, meaning beyond your team's set positions (a higher limitation-of-liability cap, or an indemnity structure outside your fallbacks), a risk that needs a second opinion, or a decision above your authority.